`POST /v1/messages/batches` is the Claude API endpoint for the Message Batches API. It accepts a group of Messages API requests, called a batch, and processes them asynchronously: the caller submits the batch and collects the answers later. Requests handled this way are charged at 50% of standard prices. In the Anthropic Java SDK, the endpoint is reached through `client.messages().batches()`.